**Q: What do I have to say to get the production report in Claude for Manufacturing? Is there a command name I need to remember?**

You don't need to memorize a name. The Claude for Manufacturing README says to describe what you need and the right skill picks it up. The skill behind the morning report is `daily-production-report`, and its description lists the kinds of request it is meant for:

- "morning report"
- "production report"
- "how did we do yesterday"
- "what's our OEE" (overall equipment effectiveness)
- "downtime report"
- "what's late"
- "what do I take into the production meeting"